"Is the text I type into a search box covered by our key too?" A developer building museum audio guides asks this after her company brings its own encryption key to Claude Enterprise. She assumes a query is treated like a chat message.

It depends on the search. With a customer-managed encryption key (CMEK), chat content is encrypted with the customer's key, but some searches send the typed terms in the request URL. Those terms might be recorded in logs outside the key.

The affected searches include boxes that look up items such as projects, artifacts, or members by name, on the web and in the apps. The search panel in the mobile apps' side menu is one such box. Chat search is also affected in Claude for iOS earlier than 1.260916 and Claude for Android earlier than 1.261123. Updating those apps keeps chat search terms out of the URL.